Priya runs internal tooling for a logistics firm, and she wants dispatchers to type a short command into a Zoom Team Chat conversation and have her backend react. She has searched her server code for a place to register the command and found nothing.

The partner-built Zoom plugin in Anthropic's knowledge-work-plugins GitHub repository covers this in its team-chat skill. Its slash-commands example explains that slash commands for the Chatbot API are configured on the Zoom Marketplace app, and that they trigger webhook events. A webhook event is a request that Zoom sends to her app's endpoint when something happens.

So Priya's work splits in two. She defines the command in her Marketplace app, under the Chatbot feature settings, and her server handles the webhook event that arrives when a dispatcher runs it.